Hoping that a wine-pairing widget would recommend a bottle sooner, its developer changed how the model's reasoning is displayed. Diners still waited for the actual suggestion. On the Claude API, when the model thinks first, its first usable output, meaning the first text or the start of a tool call, arrives only after the thinking is finished. That holds whatever the display setting is.

Two clocks diverge as a result. Time to first token stops when the response starts, thinking included, while time to first visible output can come many seconds later. A display setting also carries its own risk, since it can delay the first text. The developer treats the setting as something to test: she times the first text under both versions within the same run, and she counts thinking among the output tokens that diners are waiting on.